**Why the latest exchange ended up summarized**

Symptom: after compacting a conversation on the Claude API, the most recent question and answer exist only as part of the summary. The cause is that they were included in the compaction request, and the API summarizes all the messages it receives there. The fix is to withhold any turn that must stay verbatim, so that the request's `messages` holds older turns alone. Withholding a recent tail in this way is keep-tail compaction, available in beta with the `compact-2026-09-04` header.